Because a museum audio-guide builder runs its account linking from a server that already authenticates itself, its developer hoped to skip the code challenge step. During testing, he also noticed an extra `iss` value on the callback URL.

Claude Platform OAuth makes no exception for server-side apps. PKCE (RFC 7636) with `S256` is required on every authorization request. A missing PKCE challenge produces `invalid_request`. At the code exchange, a code that doesn't match the `code_verifier` produces `invalid_grant`, and that mismatch uses up the code.

The `iss` value is expected. It comes from authorization server issuer identification (RFC 9207) and appears on every redirect to your app. Error redirects include it too, alongside `error`, `error_description`, and `state`, so the callback handler should accept it on both paths. Claude Platform OAuth is prerelease software in beta, and its behavior can change.